**`JSON.parse(text)` after a raw-schema request in the Claude Ruby SDK**

`JSON.parse(text)` is the last step in reading a structured output in Ruby. Structured outputs make Claude's response follow a JSON schema, and with a raw schema the result is delivered as JSON text inside a content block. The code finds the block of type `:text`, takes its `.text`, and parses it.

```ruby
text = response.content.find { it.type == :text }.text
contact = JSON.parse(text)
p contact
```

The parsed hash has string keys. A contact-extraction request to Claude Opus 5.6 printed:

```text
{"name" => "John Smith", "email" => "john@example.com", "plan_interest" => "Enterprise", "demo_requested" => true}
```